**Q: Three fields, and I keep mixing up which need `anthropic.String`. What's the exact shape of a GitHub repo resource for Managed Agents in Go?**

Only the mount path is wrapped. The struct is `anthropic.BetaManagedAgentsGitHubRepositoryResourceParams`, which describes a repository mounted on a Claude Managed Agents session (a beta feature):

- `URL` is a plain string with the repository address.
- `MountPath` goes through `anthropic.String(...)` and gives the path where the repository is mounted.
- `AuthorizationToken` is a plain string that holds the GitHub token.

```go
repo := &anthropic.BetaManagedAgentsGitHubRepositoryResourceParams{
    URL:                "https://github.com/org/repo",
    MountPath:          anthropic.String("/workspace/repo"),
    AuthorizationToken: "ghp_your_github_token",
}
```

Pass the pointer as the `OfGitHubRepository` variant of an `anthropic.BetaSessionNewParamsResourceUnion`, and put that entry in the session's `Resources` slice.